**Where do the tokens come from in an executor and advisor setup?**

*Experienced API user here, sizing up the beta advisor tool for a long refactoring job. Before I pick models, I need to know how the labor is split. Is it roughly half and half between the two?*

It isn't an even split. With the Claude API advisor tool (beta), the executor does most of the token generation. The executor is the faster, lower-cost model that you set as the request's top-level `model`. The advisor, the higher-intelligence model named inside the tool definition, is consulted for planning and supplies strategic guidance during generation. In your refactoring job, expect the bulk of the generated text to come from the executor, with the advisor contributing direction on how to approach the work.